A developer who needs Claude Enterprise analytics data has to ask the organization's primary owner for a credential, since no other role can turn on the Analytics API or create its keys. The owner opens **API** under **Organization settings** in claude.ai, found at https://claude.ai/admin-settings/api-access, and turns on the **Analytics API** toggle. Clicking **Create key** under **Keys**, naming the key, choosing `read:analytics`, and clicking **Create** displays a secret, which belongs in a secrets manager. The result is an Analytics API key for the Claude Enterprise Analytics API.